**Exercise set: reasoning about Claude Managed Agents usage figures**

A multiagent session in Claude Managed Agents runs several threads. Each thread has its own `usage` with a per-thread `list_cost` and `active_seconds`. Totals for the whole session appear on the session object's `usage` field and in the `session.usage` event.

**Problem 1.** Two threads start together, run side by side for 40 seconds and stop together. How much does that stretch add to the session's `active_seconds`?

*Solution.* It adds 40 seconds. Overlap between concurrent threads is counted once in the session's `active_seconds`, and runtime cost is priced on that figure.

**Problem 2.** An analyst adds up `list_cost` across all threads, and the result disagrees with the session's `list_cost`. Which number goes in the report, and is the gap a defect?

*Solution.* Report the session number, which is authoritative. The gap is expected and has two causes. Session running time is part of the session figure, and the rounding of each figure happens independently of the others.

**Problem 3.** What shape and precision does `list_cost` have in `session.usage`?

*Solution.* It is an object of the form `{amount, currency}`, rounded to the nearest cent, and it sits beside the cumulative token totals.

**Problem 4.** During the run the agent searched the web and fetched several pages. The `server_tool_use` counts show a positive `web_search_requests` and a `web_fetch_requests` of 0. Did the fetches fail?

*Solution.* A zero proves nothing about the fetches. `web_fetch_requests` is informational and currently stays at 0 in every session, because web fetch is not metered.